`client.messages.stream(...)` and `client.messages.create(..., stream=True)` are the two streaming entry points of the Anthropic Python SDK. The first is a helper: it accumulates the response and exposes SDK-specific events. The second is the low-level form, and it hands back nothing more than an iterable of the events in the stream. Because the low-level call never assembles a final message object, it uses less memory than the helper.

```python
from anthropic import Anthropic

client = Anthropic()

stream = client.messages.create(
    max_tokens=1024,
    messages=[{"role": "user", "content": "Name three rivers."}],
    model="claude-opus-5-6",
    stream=True,
)
for event in stream:
    print(event.type)
```